**Q: All my global tools come from npm and I'd like Claude Code to stay there too. How do I get npm 12 to run its install script?**

For a global install, add Claude Code to `allow-scripts` in your user npm config. If you're on npm 12.0.x, update to 12.1 or later before saving the setting. Then read the current list, because the set command overwrites the entire value:

```bash
npm config get allow-scripts
```

Save the setting and reinstall:

```bash
npm config set "allow-scripts=@anthropic-ai/claude-code" --location=user
npm install -g @anthropic-ai/claude-code@latest
```

Any packages the first command listed go inside the quotes too, as in `"allow-scripts=@anthropic-ai/claude-code,<package>"`. Choose the native installer instead for a local install in `~/.claude/local`, or if pnpm 9, pnpm 10, Yarn 1 or another tool passes the setting to `package.json` scripts that call `npm install`.